A warehouse supervisor has an account in her company's manufacturing system with narrower permissions than her manager's. When a colleague suggests asking Claude about stock levels, she asks whether connecting it would show her records she normally can't open. With the MRPeasy plugin for Claude, it would not. Each user of the plugin signs in with their own MRPeasy account, and they see only what their MRPeasy user rights allow. The supervisor's view through the plugin is therefore bounded by the rights she already holds in MRPeasy, the manufacturing ERP. Access is also read-only and runs through MRPeasy's MCP server. She adds the plugin from the Claude plugin marketplace and signs in with her usual MRPeasy account.